# Pull request description: merge before writing Claude Tag Bundle plugins

**Scope.** This change touches the Python job that pushes our plugin list to a Bundle, the set of instructions and access that Claude Tag attaches to Slack channels. It uses Update Bundle Plugins in the Claude Tag API, a beta for Claude Enterprise organizations.

**Problem.** The job sent our saved list as is. A list of IDs replaces what the Bundle holds, so every plugin missing from our file was removed, and a removed plugin can't always be added back. Our file falls behind in two known ways. People edit the list in claude.ai, which read-only mode doesn't prevent. Also, when someone connects a credential for certain services, claude.ai adds Anthropic's plugin for that service.

**Fix.** The job now reads with Get Bundle Plugins, merges, and then updates.

```python
def build_body(wanted, last_sent, current):
    added_elsewhere = [p for p in current if p not in last_sent]
    return {"plugin_ids": wanted + added_elsewhere}
```

**Notes for reviewers.**

1. The function doesn't remove duplicates, because the API ignores repeats.
2. The body carries `plugin_ids` and nothing else. Any other field returns `400`. Ports to other languages use `pluginIds` (Java), `PluginIds` (C#), `pluginIDs` (PHP) or `PluginIDs` (Go).
3. A run with nothing to change should leave the field out, which changes nothing. It must not send `null`, because `null` clears the list just as `[]` does.

**Verification.** Check the result in a session that starts after the update, since those sessions use the new list. A session that was already running won't gain an added plugin and might keep a removed one.